The head of sales at a parts manufacturer is told by a forecasting vendor that it trains only on scrubbed data. She also knows the vendor sells to her two closest rivals. Two steps of the AI/ML procedure in the saas-msa-review skill, part of Anthropic's claude-for-legal commercial-legal plugin, speak to her worry.

On the anonymization standard, the skill says "anonymized" without a definition is weak. It has Claude ask whether the data meets GDPR Recital 26, HIPAA Safe Harbor or another named standard, and whether the anonymization is reversible.

On competitive contamination, it asks whether the vendor serves the customer's competitors. If so, training on the customer's data could leak competitive intelligence into outputs those competitors see, so the skill looks for a competitive isolation commitment in the contract.